# Briefing: how vault credentials are matched and rotated

**Subject:** MCP authentication through vaults in Claude Managed Agents. A vault is a workspace-scoped container of third-party credentials that a session references by `vault_ids`.

**What can be stored for an MCP server.** Two categories are keyed by `mcp_server_url`. A `static_bearer` credential is a fixed `token`. An `mcp_oauth` credential has an `access_token`, an `expires_at` and optionally a `refresh` block, which Anthropic uses to refresh automatically. That block's `token_endpoint_auth.type` accepts `none`, `client_secret_basic` or `client_secret_post`.

**How matching behaves at runtime.** When several vaults could supply a credential, the first matching vault wins. When none matches, the MCP connection is made unauthenticated.

**Constraints on a vault's contents.** Each key must be unique within its vault, and a vault holds no more than 20 credentials. Keys are immutable. Changing one means archiving the credential and creating a new one.

**What rotation can change.** An update may replace the secret value and the `display_name`, and on `environment_variable` credentials it may also change `injection_location`. Structural fields are locked. Credentials are re-resolved periodically, so a rotation or an archival reaches sessions that are already running.

**Diagnosing failures.** For OAuth refresh problems, call `…/mcp_oauth_validate`, which answers `valid`, `invalid` or `unknown`. Webhooks cover `vault.archived/deleted` and `vault_credential.archived/deleted/refresh_failed`.

These details come from the `cma-primitives.md` inventory in Anthropic's launch-your-agent repository, which states that the live public docs take precedence over it.